**If I go the zip route for marketplace validation, does every plugin get fully checked, including the ones referenced from elsewhere?**

No. Uploading to `validate_archive` in the Claude Enterprise Plugins API lets you check a marketplace directory that `validate_repository` cannot read, but plugin sources outside that directory still have limits.

A source on GitHub that sits outside the repository is read anonymously, exactly as it is with `validate_repository`. If that source is private, the report lists it as not found.

A source on any host other than GitHub is not fetched by either validation endpoint. Such a plugin normally receives the warning `marketplace_validate_source_not_checked`, and its check happens when the marketplace actually synchronizes. A zip-based report therefore says nothing about the content of those externally hosted plugins.